Anthropic tested the prompt audit on a migration from Claude Sonnet 4.6 to Claude Sonnet 5, using a support-desk evaluation. The audit, available in Claude Code as `/claude-api prompt-audit`, identifies prompt text and request code meant for a different model and proposes edits. On Claude Sonnet 5 it reduced the cost per ticket, and accuracy stayed the same.